A pre-profit biotech, or an early-stage, fast-growing tech company without profits, calls for enterprise value measured against sales, which is EV/Revenue. A manufacturer or telecom operator, being capital-intensive, fits EV/EBITDA (enterprise value over earnings before interest, taxes, depreciation and amortization), the most common of the enterprise value multiples. Where depreciation and amortization differ significantly, EV/EBIT, which uses earnings before interest and taxes, becomes useful. This matching of multiple to company type comes from the trading comps guidance in the initiating-coverage skill's `valuation-methodologies.md`, in Anthropic's anthropics/financial-services GitHub repository.